# Groundwork before cutting an agent's Claude API bill

Cost optimization on the Claude API begins with a step that ignores cost. The Claude Cookbook guide "Cost Optimization on the Claude API," published August 9, 2026, advises builders to confirm first that the agent does its job, whether or not the unit economics would hold up at scale. The reasoning is that a team that cannot build an agent that solves the problem will not manage to build a cost-optimal one either.

For this first stage the guide recommends running the agent on Opus or Fable. A capable model keeps the intelligence ceiling high, and the other cost levers, such as prompt caching, context management and the Batch API, should be pulled before any of the agent's overall reasoning capability is given up.

Knowing whether the agent works requires an eval, a fixed set of tasks scored the same way on every run. The eval reports two numbers:

- **Pass rate**, the share of tasks answered correctly. It establishes a quality bar, so that savings do not come from a degraded agent.
- **Cost per task**, the figure that the optimization work tries to push down.

A modest eval is enough. A few representative tasks with known-good answers will catch regressions. The guide's own example is an auto insurance claims agent, and its eval set holds ten claims, each with a correct verdict labeled by a human: APPROVE, DENY, SUPERVISOR or FRAUD. Model outputs are nondeterministic, so one configuration can score differently from run to run, and the guide advises running many parallel trials before making decisions.